`max_tokens: Field required` is the message that the Claude API returns with HTTP 400 when a request omits `max_tokens`. The full body looks like this:

```json
{
  "type": "error",
  "error": {
    "type": "invalid_request_error",
    "message": "max_tokens: Field required"
  },
  "request_id": "req_011CSHoEeqs5C35K2UUqR7Fy"
}
```

The outer `type` says only `error`. The specific type, `invalid_request_error`, and the message are nested inside the `error` object, while `request_id` is a top-level field.